InvokeModel is the API through which Amazon Bedrock's `bedrock-runtime` exposes on-demand compaction, the beta Claude feature that returns a summary of a conversation when the application sends the `compaction` parameter. On this route the beta value, `compact-2026-09-04`, is placed in the request body. The beta is needed both for the summary request and for later requests that carry the signed `compaction` block.